**Four settings to check when a server is blocked**

Dmitri maintains developer tooling at a retailer. A colleague selected **Reconnect** in Claude Code's `/mcp` list and got `MCP server <name> is blocked by enterprise managed policy`. Dmitri found nothing in the deny list and wonders what else could cause it.

Any of four Claude Code settings can block an MCP (Model Context Protocol) server and produce that message:

* `deniedMcpServers`, when an entry matches the server. The entry can also be in the user's `~/.claude/settings.json` or the project's `.claude/settings.json`.
* `allowedMcpServers`, when the server doesn't match the list.
* `strictPluginOnlyCustomization` with `mcp` locked, which blocks servers configured in `~/.claude.json` and `.mcp.json`.
* `disableClaudeAiConnectors`, when the server is a claude.ai connector.

The colleague's server is defined in the project's `.mcp.json` and isn't a claude.ai connector, so Dmitri looks next at `allowedMcpServers` and `strictPluginOnlyCustomization`.